**IP allowlisting: plan availability**

IP allowlisting in Claude is available for Enterprise plans only. The feature lets administrators of a Claude Enterprise organization control which IP addresses can access Claude through that organization, and requests from addresses that aren't on the approved list are blocked. An organization on any other Claude plan can't use it.